**Q: So any failure in the `commerce-agents` merchant agent reaches me as an `error` event, and I don't need a try/except around `stream_turn`?**

No, only some failures arrive that way. In `merchant_agent_runtime`, three kinds of turn end with an `error` event carrying a plain notice: a turn the model declines, a turn that goes past the context window, and a turn that showed nothing. An API error or a stream error behaves differently and propagates out of `MerchantAgent.stream_turn`. Your host has to catch it and emit the `error` event itself. `examples/demo_common/host.py` in Anthropic's repository shows that handling.